`type: "rbac_group"` marks the object that comes back when a Claude Enterprise group is created with `POST /v1/organizations/rbac_groups` in the Admin API. Alongside `type`, it carries an `id` that begins with `rbac_group_`, the `name`, `source_type` set to `"direct"`, a `role_ids` list with nothing in it, and the timestamps `created_at` and `updated_at`. The value `direct` means the enterprise created the group itself rather than having an identity provider provision it.

```json
{
  "type": "rbac_group",
  "id": "rbac_group_01UvWxYzAbCdEfGhIjKlMn",
  "name": "Engineering",
  "source_type": "direct",
  "role_ids": [],
  "created_at": "2026-07-09T18:00:00Z",
  "updated_at": "2026-07-09T18:00:00Z"
}
```